**Our config has a "no thinking" mode for quick lookups. What do I map it to on Claude Sonnet 5.6?**

Map it to adaptive thinking at `low` effort. Claude Sonnet 5.6 has no off setting: all of its requests run with adaptive thinking. `low` effort is the recommended destination for code that called Claude Sonnet 5.5 with thinking turned off.

Either of two request forms gives you adaptive thinking. You can name it:

```text
thinking: {"type": "adaptive"}
```

Or you can drop the `thinking` field, which the C# and Go SDKs spell `Thinking`. Dropping the field doesn't disable anything. Set the effort yourself, because Claude Sonnet 5.6 defaults to `medium` when none is given. It may be worth renaming the mode too, since the model still runs with thinking.